**Q: Every week I dig around in Brand24 dashboards and export reports just to answer simple questions from my boss. Am I right that the Claude app lets me skip that and just ask?**

Yes, that is the workflow the Brand24 app in Claude is built to replace. You put questions to Claude about your brand, your competitors or your campaigns, and the answers are based on your Brand24 data. The app's listing presents this as the alternative to three manual chores: digging through dashboards, exporting reports and analyzing mentions by hand. One of its sample questions is "Summarize my project from the last 30 days."